**What should a retailer's C-suite actually be learning about AI?**

Strategic decision-making is the focus that Anthropic's Enterprise AI Transformation Guide for Retail recommends for executive leadership. The guide counts the Chief Executive Officer, Chief Financial Officer, Chief Marketing Officer, Chief Operating Officer and Chief Merchandising Officer in this group. Their training should cover four areas: evaluating AI vendors, understanding the competitive implications of AI, assessing return on investment (ROI) in retail-specific terms, and balancing innovation with brand integrity.